`prepare_adata()` is a complete preparation function in `scripts/model_utils.py` of the scvi-tools skill in Anthropic's Bio-Research plugin. It handles mitochondrial QC filtering, cell and gene filtering, storing counts in a layer, highly variable gene (HVG) selection, which is batch-aware if `batch_key` is provided, and subsetting to HVGs. The `setup_anndata` call for the chosen model still follows it.

```python
from model_utils import prepare_adata

adata = prepare_adata(
    adata,
    batch_key="batch",
    n_top_genes=2000,
    min_genes=200,
    max_mito_pct=20
)

import scvi
scvi.model.SCVI.setup_anndata(adata, layer="counts", batch_key="batch")
```